A software company's workplace chat bot already messages engineers when their request for a bigger Claude allowance is granted. Engineers complain that they hear the news twice, once from the bot and once by email from Anthropic.

Anthropic emails the member by default when a spend limit increase request is approved. The approve call in the Spend Limits API accepts `suppress_notification` to stop that email. In the Python SDK:

```python
client = anthropic.Anthropic()

increase_request = client.beta.organization.spend_limits.increase_requests.approve(
    "slir_01AbCdEfGhIjKlMnOpQrSt", amount="75000", suppress_notification=True
)
```

The first argument is the pending request's ID. `amount` is the new per-user spend limit in minor currency units, so `"75000"` means $750.00 USD. With `suppress_notification=True`, the bot's message is the one engineers receive. This works for Claude Enterprise organizations only, using an Enterprise Admin API key with the `write:spend_limits` scope.